**Storing no secret does not mean retaining no data**

An agent that authenticates as itself leaves you no token to store, but its session transcript stays in place until you delete it, since sessions in Claude Managed Agents are stateful. Across `/v1/environments`, `/v1/sessions` and `/v1/agents`, zero data retention is therefore unavailable, with self-hosted Managed Agents under Legacy ZDR as the exception. HIPAA eligibility is absent for every Managed Agents sub-feature. Both statuses apply to workload authorization grants, the beta feature that uses `wag` credentials.